`limit_type` is an optional, nullable string on two activities in the Claude Compliance API feed (`GET /v1/compliance/activities`): `extra_usage_spend_limit_created` and `extra_usage_spend_limit_updated`. It states which type of usage credit spend limit was created or updated. Example values are organization, seat_tier, member, service and group. These five are given as examples of a string value, so code that reads the field should not treat them as a complete list.